**Teaching the Claude Tag check an organization's own topics**

An organization may want Claude to pause results on subjects beyond the built-in examples of the sensitive-content check, which screens personal connector results (from members' own claude.ai tools) before they post in Slack. An Owner can write such a topic, like "Board meeting notes are confidential", and results touching it are then held for review. The field is **Additional topics**, found within **Sensitive information requiring review** on Claude Tag's **Personal connectors** admin tab, which also displays sample categories the check targets.